Dividends larger than net income, with no explanation given, count as a bug in a 3-statement financial model. The same list includes principal payments that disagree with the debt maturity schedule, depreciation that differs from the PP&E schedule, and working capital changes entered with the wrong sign. These four items are the 3-statement entries among the model-type-specific bugs in `audit-xls`, the spreadsheet-audit skill that Anthropic includes in the earnings-reviewer plugin of anthropics/financial-services, and they apply at model scope.